**`gen_ai.tool.call.arguments`**

`gen_ai.tool.call.arguments` is an attribute on the OpenTelemetry tool spans from the Claude API and the Anthropic SDK: `anthropic.tool_use`, `anthropic.mcp_tool_use` and `anthropic.custom_tool_use`. It holds the `input` of the tool use. The attribute's type is `string`, and the value is JSON that follows the OpenTelemetry `ToolCallArguments` schema. Anthropic marks it as a Content attribute.